Does filling more of the context window move a Claude API request into a higher price? In general it does not, because standard pricing applies to long-context requests. A developer planning to send a 150,000-token prompt should still check the model, since one model has a threshold: prompts over 100,000 tokens cost more on Claude Haiku 5.5.